**Q: `revoked_count` on a `group_skill_shares_revoked` event is bigger than the length of `skill_ids`. Shouldn't those match?**

Not necessarily, because the count includes plugins. In the Claude Compliance API (`GET /v1/compliance/activities`), `group_skill_shares_revoked` means an RBAC (role-based access control) group's skill shares in one organization were revoked in bulk, with `group_id` naming the group. Its `revoked_count` is the number of distinct skills and plugins whose share with that group was revoked, equal to the combined size of two arrays: `skill_ids`, the tagged IDs of the skills, and `plugin_ids`, the tagged IDs of the plugins. An event with three entries in `skill_ids` and two in `plugin_ids` has a `revoked_count` of 5. Both arrays are optional fields, while `revoked_count` is required.